**Reading the ERP rules a Tres Finance org already has**

Seeing what rules are already in place takes one GraphQL call with a limit of 1, asking for the ERP record's ID, custom rules, and default rule:

```graphql
query {
  erp(limit: 1) {
    results { id customRules defaultRule }
  }
}
```

Complete, structured rule objects come back in `customRules`. Claude is to write each of them out by name, with a conditions summary and account assignments, into `existing_rules.txt`. That step belongs to `tres-erp-rule-suggestions`, a skill in the TRES Finance plugin for Claude Code.